**Which ID goes on a failure report: the message's or the call's?**

*My weather backend went down in the middle of a call. The Claude API response has a `msg_` ID and a `toolu_` ID, and I don't know which to quote or where the exception text belongs.*

Quote the `id` from the `tool_use` block, which is the `toolu_` value. For a client tool (one that your own code runs), a failure is reported as a `tool_result` block in a `user` message:

```json
{
  "role": "user",
  "content": [
    {
      "type": "tool_result",
      "tool_use_id": "toolu_01A09q90qw90lq917835lq9",
      "content": "ConnectionError: the weather service API is not available (HTTP 500)",
      "is_error": true
    }
  ]
}
```

`tool_use_id` ties the report to the call it answers, `content` holds the error message, and `"is_error": true` marks the result as a failure.